**Why a long prompt in a Claude Desktop link is cut short**

Roughly 14,000 characters is as much prompt text as a link can prefill in Claude Desktop, and longer text is truncated. The limit applies to `q`, the prompt parameter of `claude://` deep links on macOS, Windows, and Linux. Anyone building these links has a second rule to follow, which covers every parameter and not only the prompt: values need URL encoding. Spaces turn into `%20`, slashes into `%2F`, and an apostrophe into `%27`, as this new-chat link shows:

```
claude://claude.ai/new?q=Summarize%20this%20week%27s%20release%20notes
```